The flashcards skill belongs to the law-student plugin in Anthropic's GitHub repository anthropics/claude-for-legal. A student invokes it with this command:

```
/law-student:flashcards
```

It either generates flashcards or drills them, and its aim is black-letter memorization, meaning recall of legal rules. Cards are sorted into Leitner-style buckets, which are stages a card moves through as the student answers it. Each subject's cards are stored in markdown, and the drill mode relies on the student's own assessment of each answer.